# Glossary: five terms behind Claude's coding benchmark numbers

Each entry is illustrated with Anthropic's runs on its own subset of SWE-bench Pro, a public software engineering benchmark.

**Default effort.** Effort is a setting that trades cost for intelligence, and the default is the level a model uses when you choose none. It is model-specific: `medium` for Claude Opus 5.5, `high` for Claude Sonnet 5.5, and `high` for Claude Fable 5.2 on the Messages API.

**`xhigh`.** An effort level that Anthropic ran once for Claude Opus 5.5 on this subset. It gained about 1.4 points over `high` at 2.5 times the cost of `high`.

**Per-turn cap.** A limit on tokens in each turn, set to 16,384 in these runs. It cut off 2 Claude Opus 5.5 attempts at `xhigh` and none at `low`, `medium`, or `high`. For Claude Fable 5.2, run once each at `low` and `high`, it ended 8 of 463 `high` attempts, which counted as failures, and no `low` attempts. A safety monitor stopped one further `high` attempt whose changes had passed the tests; it was also scored as a failure, and omitting it would give 96.5% at `high`.

**Escalation.** Running tasks at a lower effort and re-running only the failures at a higher one. With Claude Opus 5.5, `low` followed by `high` on the failures solved 96.4% to 97.5% for about $0.17 USD. Sending everything to `high` solved 94.8% to 95.8% for $0.29 USD.

**Consult.** A call from the working model to a second model through the advisor tool. On September 24, 2026, Claude Sonnet 5.5 made one attempt on each of 20 problems with a Claude Opus 5.5 advisor. At `high` it made no consults, whether or not it had the system prompt that the advisor tool documentation suggests for coding tasks.